Text scrolled past in the terminal, then stopped, and Hiro couldn't tell whether his recipe-sharing site's release agent had more to say. He was running the Python program from the async tools tutorial for Claude Managed Agents (beta), which deploys in a background thread while asking the agent for a release note.

The answer is in the final line. The program prints the agent's messages first, and a normal run closes with:

```text
Session idle: end_turn
```

That line means the agent's turn is over. It comes from this branch of the event loop:

```python
case "session.status_idle":
    if event.stop_reason.type != "requires_action":
        print(f"Session idle: {event.stop_reason.type}")
        break
```

Silence alone tells Hiro nothing. The session can go idle at `requires_action` while the `deploy` call still waits for its result, and at that point the program prints no closing line and keeps reading.